For a demo, a developer of a warehouse-robot maintenance log tightened how his Claude Managed Agents agent gets approval for tool calls. Afterwards he tries to undo the change by emptying the setting to `default_config: {}`.

In files synced by `ant apply` (the `ant` CLI, version 2.18.0 or later), that is the wrong way to reset. A key inside a field, such as a toolset's `default_config` or the `permission_policy` within it, is changed or reset by writing out the full value wanted, even when that value is the default. Deleting the key or writing `{}` is not a substitute. If he wants the `auto` policy, the file states it:

```yaml
tools:
  - type: agent_toolset_20260401
    default_config: {permission_policy: {type: auto}}
```

`metadata` is the exception: deleting one of its keys from the file does remove that key.